**/chronology**

The `/chronology` skill belongs to the Litigation Legal plugin for Claude Cowork. It builds a new chronology, or updates an existing one, from declared document sources and uploads. The skill extracts dated events, removes duplicates, and tags each event by significance according to the matter theory.